Adding a document to a project's knowledge base in a Claude Enterprise organization is logged as `project_document_created`, and removing one as `project_document_deleted`, both against a `chat_project_document` entity. Changes to the project itself use the `chat_project` entity. A user who creates, renames or deletes a project generates `project_created`, `project_renamed` or `project_deleted`. A change in visibility generates `project_visibility_changed`, with the new setting in `updated_privacy`. Projects on the new version, which is in beta, are left out of audit log exports.